Years ago, a fitness-studio booking product made its first Claude API key without creating a workspace, and part of its client traffic still uses that key. The team assumes this original workspace sits outside any new agreement.

It doesn't. Accepting the Platform Zero Data Retention terms turns on zero data retention (ZDR) access to the models they cover in every workspace without 30-day retention, and the Default Workspace is included. For a vendor whose end customers (its clients) apply to Anthropic for ZDR, any unapproved studio whose requests pass through such a workspace would get ZDR there. The fix is ordering: create and test a ZDR workspace and a 30-day-retention workspace, send unapproved customers through the second, and only then have the admin accept. The single exception is a vendor that uses only a model for which Anthropic has given it a later date.